At a 3D-printing farm, an agent on `claude-opus-5-6` diagnoses failed jobs by running shell commands. The commands are one-liners, so the developer assumed the first step would barely dent the token allowance and ignored the reasoning that comes before each command.

Task budgets count that reasoning. In this beta Claude API feature (header `task-budgets-2026-03-13`), thinking tokens and tool calls come out of the same advisory countdown. Anthropic's worked example uses a single `bash` tool and this setting, in Python:

```python
output_config = {
    "task_budget": {"type": "tokens", "total": 100000},
}
```

The first assistant message holds a `thinking` block and a `bash` `tool_use` block, together 5,000 generated tokens. Claude stops with `stop_reason: "tool_use"`, and the countdown ends near 95,000 before any tool result has come back. How thoroughly Claude reasons about each step is controlled separately by `effort`, which also goes in `output_config`.